**Can someone sanity-check my config? I put `{"type": "memory", "name": "agent_memory"}` in `tools` and was about to add JSON Schema for the arguments.**

Both values are wrong for Claude's memory tool, and the schema isn't needed. The `type` is the versioned string `memory_20250818`, and `memory` is the only name the tool accepts, so `agent_memory` has to go:

```json
{"type": "memory_20250818", "name": "memory"}
```

Those two fields are the whole configuration on the Claude API. Memory is an Anthropic-provided tool, which means you don't define an input schema for it. What remains for you is the client-side handler, the code in your application that carries out each memory command Claude requests.